**Looking up a plugin by its name returns an error**

Putting a plugin's name into `GET /v1/organizations/plugins/{plugin_id}` fails with `400` if the value does not carry the `plugin_` prefix. A correctly prefixed value that is absent from the organization's inventory gets `404` instead. The Claude Enterprise Plugins API does not treat names as organization-wide identifiers: plugins in different marketplaces may have the same one, and a member's rename in claude.ai changes it, though organization-owned plugins keep theirs fixed. The value to pass is the plugin's `id`.